A single word such as "warmup" is enough for the user turn when filling the Claude prompt cache ahead of traffic. The text gets processed along with the rest of the input at prefill, yet it never receives a reply, so its wording is free as long as it is not merely whitespace. This throwaway turn is the placeholder message of a `max_tokens: 0` pre-warm request, written in JSON as:

```json
{"role": "user", "content": "warmup"}
```